Kenji likes to try two approaches to a bug side by side, so he often splits a Claude Code conversation into a second copy. His start-of-session script is set to run for new and resumed sessions, yet the split-off copies never trigger it.

Those copies have their own matcher. A `SessionStart` hook runs when a session begins, and its matcher selects sessions by how they were initiated. A new session forked from an existing one matches `fork`, which fires in four cases:

* `--fork-session` used with `--resume` or `--continue`
* the `/fork` background copy
* `/branch`
* a conversation that is moved to the background

The first case is easy to misjudge: adding `--fork-session` to `--resume` yields `fork`, not `resume`. Kenji registers his script for the `fork` matcher as well, and its input then shows `source` as `"fork"`.